**Our monitoring dashboard for Claude calls has a column labeled TTFT that jumps around. What is being measured, and what moves it?**

TTFT is short for time to first token, a performance metric. The clock starts when the language model receives a prompt and stops when it generates the first token of its output, a token being the smallest unit of text the model works with. It tells you how quickly a response begins, and lower values mean a faster start. Four factors can influence it: the size of the model, the capabilities of the hardware, network conditions, and the complexity of the prompt. Any of these is worth checking when the column changes.